After a teammate changed an organization setting through a script, Priya, who runs internal tooling at an architecture firm, looks at the saved output and cannot tell whether activity capture for their Claude organization ended up on or off.

The answer is in the `state` field. In an organization's Compliance Settings on the Claude API, `state` reflects whether the Compliance API is enabled. The beta endpoint `POST /v1/organizations/compliance_settings` returns it as an object, so the output reads like this when the Compliance API is on:

```json
"state": {
  "type": "enabled"
}
```

A `type` of `disabled` means that the Compliance API is off. The example response also holds a separate `access_transparency` object with its own `type`, so Priya takes care to read the value under `state` and not the neighboring one.